**The env vars are set in my terminal and requests succeed. What could be wrong with timing from there?**

*I'm running the benchmark inside a Claude Code session.*

Working requests don't prove that the values belong to your application. The shell in a Claude Code session may hold Claude Code's own credential variable and base URL, which aren't necessarily the ones your app uses for the Claude API. Compare both against the application's config or code before the billed run, and name them in the run's plan.

Unattended work has a stricter rule. The details go into the plan stated before you leave, and if the code doesn't settle which credential and base URL the application uses, that run doesn't happen.